# Worked example: a nightly deployment that uses a vault

This example wires a Claude Managed Agents deployment to an agent, an environment and a vault with `ant apply`, the file-syncing command of Anthropic's `ant` CLI (2.18.0 or later). Run every command from the repo root.

**Step 1: create the vault.** A vault file describes only the container. It creates and renames the vault and never holds a credential.

```yaml
# vaults/team.yaml
display_name: Team
```

```sh
ant apply vaults/team.yaml
jq -r '.resources["./vaults/team.yaml"].id' claude-lock.json
```

The first run writes `claude-lock.json`, the record of each resource's ID, into the current directory. Commit it, since later runs rely on it to update the same resources instead of creating duplicates.

**Step 2: add credentials.** Use `ant beta:vaults:credentials create` or an SDK. `ant apply` never reads or diffs them.

**Step 3: write the deployment.** Its Markdown body is the message that starts each run.

```markdown
---
# deployments/nightly.md
agent: ../agents/summarizer.md
environment_id: ../environments/cloud.yaml
vault_ids: [vlt_...]
---

Summarize X
```

The agent and environment are given as paths relative to `deployments/nightly.md`. `vault_ids` is the exception: it takes `vlt_...` IDs rather than paths, which is why the vault was applied first. Replace the placeholder with the ID printed in step 1.

**Step 4: apply.**

```sh
ant apply deployments/nightly.md
```

Passing the deployment alone is enough. `ant apply` also applies the agent and environment files it references, in dependency order, and fills in their IDs.

**Variation.** If the environment is not managed by these files, write its ID (`env_01...`) in `environment_id`. The same goes for an agent (`agent_01...`). Anything else is sent as written.

Removing the vault later with `--prune` archives it, and archiving purges its secrets.